Seven platforms let a developer test one prompt at each level of Claude's token spend under stable status. Amazon Bedrock, Amazon Bedrock (bedrock-runtime) and Claude Platform on AWS are three of them. Claude Models on Google Cloud counts twice, as Anthropic managed and as Google managed. Microsoft Foundry and the Claude API complete the set. The feature is also ZDR-eligible (zero data retention), although Covered Models are subject to restrictions. These terms describe comparing Claude effort levels.